Leaving the response to the customer is the right move in one 403 situation on Claude Platform. It arises for a platform offering Enterprise Frontier Safeguards (EFS) whose attempt to respond is rejected with that status while the customer does the review from their own bucket. Under that condition, the customer is the one who responds to the Safety Case.